**Where do I get the app for a one-machine pilot of Claude Desktop on 3P?**

*I'm new to this. Is there a special download, and can I skip the Windows admin pop-up?*

For single-machine setup, install Claude Desktop from claude.com/download. Claude Desktop on third-party (3P) is that same standard app plus a configuration that activates third-party inference mode. Two cautions apply. First, don't install it on a device where your organization has already deployed Claude Desktop. Second, on Windows the administrator prompt needs approval, either from you or from an administrator. If nobody approves it, Claude can't run shell commands in tasks, the sessions where Claude works with files and tools on your device.